**Confirming that a TypeScript MCP server builds and runs**

To confirm that a Model Context Protocol (MCP) server is working, a developer runs `npm run build` and expects no errors, then checks that an executable `dist/index.js` was created. The server should run with this command:

```bash
node dist/index.js --help
```

Every import should resolve, and sample tool calls should behave as expected. These five checks are the testing and build items of the checklist in the Node/TypeScript MCP Server Implementation Guide, from the mcp-builder skill in Anthropic's anthropics/skills repository. It covers v1 of `@modelcontextprotocol/sdk` and refers new servers to a v2 guide.